The Finance plugin for Claude Cowork streamlines finance and accounting work, ranging from journal entries and reconciliation through financial statements and variance analysis. It ships with the `/variance-analysis` skill and seven other close-week skills. The plugin is optional when the goal is variance commentary. Where an admin manages plugins and has not made Finance available yet, the user can skip installing it, because a plain prompt typed into Cowork still produces the commentary.